Marisol runs a small catering business and meets dozens of people a month: venue managers, florists, past clients. She forgets what she last discussed with whom, and she wonders whether anything she can add to Claude would help her keep track of people.

Bondery is a plugin in the Claude marketplace, listed at claude.com/marketplace/plugins/bondery. Its listing describes it as a personal relationship manager, or PRM, "for the people who matter." The listing names four uses: briefing yourself before a meeting, getting to know someone, saving a conversation, and knowing who to reach out to. Those match Marisol's gaps closely, from preparing for a call with a venue manager to recording what a florist promised. The listing page carries an "Add to Claude" link for adding the plugin.